The payroll-prep skill belongs to Anthropic's small-business plugin, published in the GitHub repository anthropics/knowledge-work-plugins. In Step 3, "Total the hours," it tells Claude to compute six kinds of time: regular, overtime, double time, PTO (paid time off), holiday and unpaid time. Claude works these out at three levels, in order: first per person, then per crew, and finally for the whole payroll run.